**`voyageai.Client()` in Python**

`voyageai.Client()` creates the VoyageAI client used to generate text embeddings, for example in a RAG (retrieval-augmented generation) pipeline built with the Claude API. The setup imports `load_dotenv` from `dotenv` along with `voyageai`, calls `load_dotenv()` to load the `.env` file containing `VOYAGE_API_KEY`, and then creates the client:

```python
from dotenv import load_dotenv
import voyageai

load_dotenv()
client = voyageai.Client()
```